**An onboarding conversation about the order of ZDR work**

Priya had just joined a team that sells a product built on Claude Platform. The team planned to offer zero data retention (ZDR) to its customers, known as end customers. She asked Tomas, the lead, why nobody had accepted the Platform Zero Data Retention terms yet.

"Because accepting too early can hand ZDR to end customers who aren't eligible," Tomas said. "We read up on separating eligible traffic before anyone accepts."

"We have two organizations. Could we accept in the one that's ready?"

"No. When you offer ZDR from more than one organization, traffic has to be separated in all of them first. If they're linked, accepting in one can switch ZDR on in the other. If they aren't linked, we accept in each."

Priya asked what the whole job looked like.

"There are three parts. We check end customers against Anthropic's criteria, and one way to do that is matching them against Anthropic's eligibility list on our own systems. Then eligible traffic gets separated from the rest. After the user profiles are created, we mark the eligible end customers."

"Who ends up eligible?"

"Companies that have a direct agreement with us and are on the list. Companies with that agreement that meet criteria Anthropic approved in writing count too. We don't start serving anyone else with ZDR."

"And the ones left over?"

"They get standard data retention on the models the check covers."